Microsoft Foundry has no `/v1/user_profiles` endpoints, so the user profiles that attribute Claude requests to end customers are created in a Claude API organization. The thing to link on the Foundry side is the organization that holds your Foundry resource: connect it to the Claude API organization before sending any profile ID. The arrangement works only for Foundry deployments hosted on Anthropic.